**One conversation or several: two architectures for a Claude support chatbot compared**

A support chatbot on the Claude API can handle every request in a single conversation, or it can sort requests first and send each one to a specialist. The sorting step is an intent classifier: a separate step that looks at the customer's initial query and determines where it should go.

| | Single conversation | Classifier-routed |
|---|---|---|
| How it grows | Better prompts, more tools | An added architectural layer |
| Path of the first query | Straight to the chatbot | Through a decision tree, via the classifier, to a specialized conversation |
| System prompts and tools | Shared by all tasks | Each specialized conversation has its own |
| Extra Claude call for routing | None | One, which can increase latency |
| When to consider it | Before adding any layers | When tasks are incredibly varied |

The left column comes first. Before changing the architecture, check whether prompt engineering has been used to the full, then add tools to the prompt and see whether the required functionality is now within reach. Those tools can include prompt chains. Both options are less exhaustive than a new layer.

The right column becomes worth considering once the range of tasks is extremely wide. Picture an insurer whose chatbot must quote new policies, explain coverage and look up customer details. With a classifier, the quoting conversation could hold the quote tool and a system prompt written for quoting, while the account conversation holds the lookup tools and its own instructions. The price of that separation is the additional call to Claude, which may leave the customer waiting longer.